**I figured one scope covers the whole Cobrowse SDK API, and that the Zoom plugin's reference file would tell me what it's called. Does it?**

Neither assumption is safe. The Cobrowse SDK API reference in the partner-built Zoom plugin, part of Anthropic's knowledge-work-plugins repository, says that scope names are defined per operation, and that they frequently use granular names. Scopes are the permissions that an app needs for a call, so you should look them up for each endpoint you plan to use. The reference's endpoint table gives only the method, path, summary and operation ID, with no scope column. Its instruction is to check the Zoom API Hub page for the operation to find the exact scopes, and to do that before implementation.